Which `multiagent` type does an agent need in Claude Managed Agents (beta)? List what it must do. Handing tasks to agents you named in advance, or asking an advisor model for guidance, works under both types that the API accepts. Writing a program that runs many agents in the background (a workflow run), or defining its own subagents, rules out `coordinator`, which supports neither, and points to `multiagent_20261001`. Platform matters as well: Amazon Bedrock limits the block to `coordinator` and doesn't provide advisor models.